A university's Google Workspace admin blocks third-party Marketplace installs. Several researchers now ask for Claude in their spreadsheets, and he does not want to open the whole Marketplace to satisfy them.

He has two ways to enable Claude for Google Workspace, the Docs, Sheets, and Slides sidebar extension in beta for Pro, Max, Ultra, Team, and Enterprise plans.

**Allowlist it.** In the Google Admin console, under Apps, Google Workspace Marketplace apps, Settings, he sets Marketplace access to "Allow users to install and run only allowlisted apps." He then adds Claude under Apps list, Allowlist app. Users install it themselves afterward.

**Admin install it.** Signed in as a super admin, he clicks "Admin install" on the Claude Marketplace listing and chooses who receives it. This works even while user installs are blocked, so his current block can stay in place.